The lathe that stopped this morning has only two work orders to its name, and the cell supervisor assumes its past can tell him nothing. An identical lathe in the next bay has been running for years.

Claude for Manufacturing's breakdown-diagnosis skill handles this when it mines close-out notes, the free text technicians write when closing a work order. It tells Claude to search the failed asset first and then siblings of the same model. A machine that is new or has thin history is not a dead end, the skill's reference says, because the same model in the next bay has been failing in the same ways for years.

The notes found are weighted by symptom similarity first and by recency second. A note from two years ago that describes this exact symptom therefore beats a generic note from last month.